**Seeing what is mounted on a session from Java**

Given only a session ID, Java code can look up what a beta Claude Managed Agents session has mounted and obtain the identifier of a GitHub repository among those resources. That identifier is what a token rotation on the repository needs. The lookup is `client.beta().sessions().resources().list(...)`, and a repository entry yields its ID via `.asGitHubRepository().id()`:

```java
var listed = client.beta().sessions().resources().list(session.id());
var firstEntry = listed.data().get(0); // a GitHub repository in this session
System.out.println(firstEntry.asGitHubRepository().id());
```